Access to Anthropic's safeguards program arrived this morning for a company that makes field-service dispatch software, and its infrastructure lead went looking for the place to manage keys. The Claude Console shows nothing of the kind.

The control she wants is **Encryption keys**, used with Enterprise Frontier Safeguards (EFS) on Claude Platform. Two checks come first when it is missing:

- She has the Organization Admin role.
- **Organization** is selected on the **Data retention** page.

Timing also matters. The point for escalating is a day after getting access to EFS, and she has had access for only a few hours. If both checks pass and **Encryption keys** is still missing once that day has gone by, she should ask her Anthropic account team or contact support at https://support.claude.com/en/articles/9015913-how-to-get-support.